The Concentriq LS plugin gives Claude four kinds of abilities inside Concentriq LS, according to its listing in the Claude marketplace. Claude can search repositories, folders and cases. It can view images, it can create annotations, and it can read AI analysis results. The listing presents the plugin as a way to work with a user's pathology images by connecting Claude to Concentriq LS.